Months after hearing that Anthropic was previewing a new assistant app that reaches out on its own, a freelance translator wonders whether he still has to sign up and wait for an invitation, and whether his subscription covers it.

The app is Claude Duet, in which Claude works as a proactive agent. Anthropic first opened it as a research preview. An update dated December 10, 2026 announced that Claude Duet was out of research preview and included in the Pro, Max, Ultra, and Team plans, with no waitlist. Two conditions decide the translator's case: he needs one of those four plans, and he needs to be in a supported country. If both hold, there is no queue for him to join.